**I'm new to Claude Managed Agents. I set up an Outcome with a rubric and the agent keeps revising its file, which is great, but where can I read what the grader actually said about it?**

The grader's response is on the `span.outcome_evaluation_end` event, which closes each grading pass. Outcomes is part of the Managed Agents beta, and the grader is the second agent that checks the writer's artifact against your rubric. The event carries two fields that you want: `result` holds the verdict, such as `needs_revision` or `satisfied`, and `explanation` holds the feedback text. With the Anthropic Python SDK, where `client` is `anthropic.Anthropic()` and `session` is your session:

```python
BETAS = ["managed-agents-2026-04-01"]

with client.beta.sessions.events.stream(session.id, betas=BETAS) as stream:
    for ev in stream:
        if ev.type == "span.outcome_evaluation_end":
            print(ev.result)
            print(ev.explanation)
```

A run with several passes produces one such event per pass.